**Full-conversation resume: the required parts**

A full-conversation resume is one way to continue a Resumable Messages (beta) turn on the Claude API after a continue request returns an `error_code` starting with `thread_`. It can open a new message thread or go without `thread`. The request must include:

- `system` and `tools`, which a thread continue request leaves out
- the earlier turns
- the complete blocks of the paused turn
- the same token
- the same beta headers

The limit on fields that can change when resuming still holds in a new thread.